# Collection Paths and Item Paths in the Zoom Phone API

A collection path addresses a whole set of resources, and an item path ends in an ID that picks out one. Four groups of Zoom Phone API endpoints, taken from the Zoom plugin's Phone reference in Anthropic's knowledge-work-plugins repository, divide their operations between these path types differently.

Provision templates show the fullest split. On the collection `/phone/provision_templates`, GET lists (`listAccountProvisionTemplate`) and POST adds (`addProvisionTemplate`). On the item `/phone/provision_templates/{templateId}`, the operations are `GetProvisionTemplate` with GET, `updateProvisionTemplate` with PATCH and `deleteProvisionTemplate` with DELETE.

The private directory comes close but has no GET for a single member. Its collection, `/phone/private_directory/members`, carries `listPrivateDirectoryMembers` (GET) and `addMembersToAPrivateDirectory` (POST). Each member is keyed by extension ID at `/phone/private_directory/members/{extensionId}`, which carries `updateAPrivateDirectoryMember` (PATCH) and `removeAMemberFromAPrivateDirectory` (DELETE).

Phone numbers are listed at `GET /phone/numbers` (`listAccountPhoneNumbers`). The item `/phone/numbers/{phoneNumberId}` supports GET (`getPhoneNumberDetails`) and PATCH (`updatePhoneNumberDetails`). Adding BYOC phone numbers happens on a separate path, `POST /phone/byoc_numbers` (`addBYOCNumber`).

Peering numbers, under the Provider Exchange tag, have no item path. All four of their operations share one collection:

```
GET    /phone/peering/numbers   listPeeringPhoneNumbers
POST   /phone/peering/numbers   addPeeringPhoneNumbers
PATCH  /phone/peering/numbers   updatePeeringPhoneNumbers
DELETE /phone/peering/numbers   deletePeeringPhoneNumbers
```

The tag's fifth operation, `listCarrierPeeringPhoneNumbers`, lists carrier peering phone numbers at `GET /phone/carrier_peering/numbers`.